**Making a list for our design review: what are the options for authenticating to Claude Platform?**

Anthropic's Authentication documentation compares four: CLI sign-in, Workload Identity Federation, App Attest, and API keys.

App Attest is the option for iOS and macOS apps that call the Claude API directly from the device. Each installation uses Apple's App Attest service to prove that it is a genuine, unmodified build of the registered app. Anthropic then issues an access token that expires after 1 hour and bills your workspace, so the app ships no API key. App Attest is available only for requests to `api.anthropic.com`, needs a physical device with a Secure Enclave, and is used through the Claude for Foundation Models Swift package, which is in beta and requires the OS 27 betas.